The `scope.workspace_id` field identifies the workspace of an API key returned by Anthropic's Admin API. It replaced the top-level `workspace_id`, which keys stopped returning in Claude API version `2026-10-21`. A key that belongs to the default workspace has that workspace's ID in `scope.workspace_id`, like a key in any other workspace. The exception is a key scoped to the organization, on which `scope.workspace_id` is absent.